Noor's helper function for a genealogy research service attaches the subscribing archive's identifier to everything bound for Amazon Bedrock: live chats, an older feature still on Claude Opus 4.1, and a weekly bulk job that summarizes scanned records.

The identifier is a user profile ID (`user_profile_id`), which attributes a request to an end customer, and the helper needs two exceptions.

First, Claude Opus 4.1 is the one model that doesn't accept the ID. A request to it that includes the ID can fail with a `400`. Every other model accepts it.

Second, batch inference jobs should be sent without the ID, so the weekly summaries drop it too.

Requests that lack the ID aren't attributed to an end customer. The Opus 4.1 feature and the bulk job therefore run unattributed, while chats on other models keep the field.